**If I only listen to the main session stream in Claude Managed Agents, how much of a workflow run will I see?**

You will see its lifecycle, but not its prompts. In Claude Managed Agents (beta), a workflow run executes a program written by the primary thread's agent and creates session threads. The primary stream, `/v1/sessions/{session_id}/events/stream`, receives:

- `session.thread_created` for each run thread, carrying the run's `workflow_run_id`.
- Each run thread's `session.thread_status_running`, `session.thread_status_idle` and `session.thread_status_terminated` events.
- The `workflow_run.*` events.
- A run thread's tool calls that need your client, which the server cross-posts as it does for any child thread.

The prompt given to a run thread is an `agent.thread_message_received` event, and it remains on that thread's own stream. Reading it means going to the thread's events.